**Reference: the tools of the Nimbus Land plugin for Claude, compared by group**

Nimbus Land is an app hosting service whose plugin appears in the Claude marketplace. Its listing names the plugin's tools in alphabetical order. Sorted here by what their names refer to, they fall into three groups.

| Group | Subject | Tool names |
|---|---|---|
| Deployment and setup | Deploying | `deploy_app`, `deploy_source` |
| | Source and repository | `detect_source`, `create_source_upload`, `connect_repo` |
| | Additions to an app | `add_sqlite_database`, `add_volume` |
| Inspection | Apps | `get_app`, `list_apps`, `get_app_health`, `get_app_logs` |
| | Builds | `get_build`, `get_build_logs`, `list_builds` |
| | Configuration and databases | `get_env`, `list_databases` |
| Monitoring | Errors | `get_error`, `list_errors` |
| | Traces and incidents | `get_trace`, `list_traces`, `list_incidents` |
| | Traffic and usage | `get_analytics`, `get_traffic`, `get_browser_vitals` |

The groups differ in their naming. All of the inspection and monitoring tools start with `get_` or `list_`, whereas the deployment and setup tools use other verbs: add, connect, create, deploy and detect. Apps, builds, errors and traces each have both a `list_` tool and a matching `get_` tool. Incidents and databases appear with `list_incidents` and `list_databases` and have no `get_` counterpart among the listed names.

A warning follows the tool list on the Nimbus Land listing, and it bears on how far these names can be relied on: "Only use plugins from developers you trust. Anthropic does not control which tools developers make available and cannot verify that they will work as intended or that they won’t change."